Blanking fields on a rewrite is how a register loses the one deadline that matters. In Claude for Manufacturing, the escape clock, containment and recurrence fields are owned by the `ncr-writeup` skill, so a later update reads the Quality Register row keyed `<site>_<ncr_ref>` and preserves them. The update contributes four items: how far the 8D report has progressed, the leading cause marked as a candidate, the supplier-caused flag, and, once committed, the effectiveness-check date. A missing row is built from the nonconformance report in hand. The skill responsible for this update is `root-cause-capa`.